Read-only actions and most edits to files in the working directory keep running with no prompt in Claude Code even when the server isn't checking a session's actions; protected paths are excluded from that allowance. A shell command that changes something is different. It belongs to the actions auto mode would check, so from February 16, 2027, in an auto mode session without server-side checks, it waits for approval or is denied.